The MCP Antitrust Policy bars product plans and business strategy from Model Context Protocol Project Meetings, its term for project-related or sponsored meetings, conference calls and other forums. In fact or appearance, participants must not discuss or exchange information on individual companies' plans for the design, characteristics, production, distribution, marketing or introduction dates of particular products, including proposed territories or customers. Confidential or otherwise sensitive business plans or strategy are prohibited topics as well.